Each `OfGitHubRepository` entry in the Go SDK's session resources slice mounts one repository, and a Claude Managed Agents session accepts several such entries. The repositories end up side by side at their own mount paths, such as `/workspace/frontend` and `/workspace/backend`. An `AuthorizationToken`, the GitHub token, is set on every entry. The finished slice is passed as `Resources` in `anthropic.BetaSessionNewParams`.

```go
resources := []anthropic.BetaSessionNewParamsResourceUnion{
    {
        OfGitHubRepository: &anthropic.BetaManagedAgentsGitHubRepositoryResourceParams{
            URL:                "https://github.com/org/frontend",
            MountPath:          anthropic.String("/workspace/frontend"),
            AuthorizationToken: "ghp_your_github_token",
        },
    },
    {
        OfGitHubRepository: &anthropic.BetaManagedAgentsGitHubRepositoryResourceParams{
            URL:                "https://github.com/org/backend",
            MountPath:          anthropic.String("/workspace/backend"),
            AuthorizationToken: "ghp_your_github_token",
        },
    },
}
```